An engineer at a translation agency has to move sign-in to HTTPS before upgrading self-hosted Claude Managed Agents from 0.17.0 or earlier. While there, she plans to tidy up by renaming the issuer entry, and she wonders whether translators will still see their own work.

They might not. The server identifies a resource's owner by two values: the issuer entry's `name` and the caller's subject, meaning the ID picked out by `subject_claim`. Changing the provider, the entry `name`, or the subjects can lock callers out of their resources or hand them someone else's. All three must stay the same.

Her first step is to confirm that each caller gets an identical subject at the HTTPS address. If any subject differs, she stops there and follows the documentation shipped in the new release's archive.